To stop a staging workspace's monthly bill from growing past a chosen cap, an organization works in the Claude Console at `platform.claude.com/spending/spend-limits`. The dropdown under **Workspace limits** selects the workspace, and the **Set limit** or **Adjust limit** button next to **Monthly spend limit** sets the cap. One exception applies: on Claude Platform on AWS and Claude Models on Google Cloud (Anthropic managed), the default workspace can't have this cap, which is known as a workspace spend limit.